**Q: Why would adding a tool halfway through a chat trigger a 400 on Claude Fable 5.2? I only changed the `tools` list.**

Rebuilding `tools` between requests invalidates the thinking blocks that follow the changed content. On Claude Fable 5.2, the same thing happens if you rebuild `system`, edit earlier messages, or compact the conversation on the client. When a later request sends one of those invalid blocks back, the API returns a 400 error.

The `prefix_mismatch_behavior` setting decides the outcome. Its default, `"error"`, produces the 400; with `"drop_block"`, the API drops the invalid block instead. Treat `"drop_block"` as a stopgap, since dropping blocks can raise output tokens. The lasting fix is to freeze `system` and `tools` at session start and keep the history append-only.